The settings hierarchy of Claude Tag (Claude as a teammate in Slack) has your organization's Slack defaults at the top, workspaces in the middle and channels at the bottom. The Slack defaults are in claude.ai. A workspace inherits from them, and a channel inherits from its workspace. No single rule governs how values pass down, because every setting has its own inheritance rule. The Claude Tag API, in beta for Claude Enterprise organizations, changes and audits the settings of workspaces and channels.